**What the MCP tunnels preview provides**

The MCP tunnels feature of Claude Platform sends traffic through to MCP servers that live inside your private network. It is a research preview, so you ask for access at `claude.com/form/mcp-tunnels` before trying it. Hosting is outside its scope: a tunnel forwards traffic to servers you operate and never runs them itself. For that reason, one or more MCP servers already running in your private network is a prerequisite for any deployment.